A Python developer at a market-research platform wants a client's Claude traffic on Amazon Bedrock to run under that client's project. She puts the project ID into the Anthropic SDK's workspace ID argument, since the name looks close enough.

That argument does not name the project. For Enterprise Frontier Safeguards (EFS), which keeps retained prompts and responses in customer-controlled storage, each request must name the end customer's project and linked user profile. The SDK's `bedrock-runtime` client calls `InvokeModel`, and `InvokeModel` reads the project from the `X-Amzn-Bedrock-ProjectIdentifier` header. With the latest Anthropic Python SDK and its Bedrock package installed, the call is:

```python
from anthropic import AnthropicBedrock

client = AnthropicBedrock(aws_region="us-east-1")

message = client.messages.create(
    model="us.anthropic.claude-fable-5-2",
    max_tokens=128,
    messages=[{"role": "user", "content": "Hello"}],
    user_profile_id="uprof_011CZkZCu8hGbp5mYRQgUmz9",
    extra_headers={"X-Amzn-Bedrock-ProjectIdentifier": "proj_abc123def456"},
)

print(message.content)
```

The correction matters because a request naming no project can be served without EFS and return no error.